**Q: My teammate wants to list every tricky spot before we translate anything. I'd rather translate and then audit. Which did Anthropic's engineers do?**

One did each. Jarred Sumner (Bun, Zig to Rust) and Mike Krieger (Python to TypeScript) both created gap inventory files. These capture implicit knowledge in the original code that the new language requires to be handled, such as who frees a buffer or what shape of object a function accepts.

Sumner inventoried the gaps up front, which is the order that Anthropic's six-step process follows. Krieger chose to translate first and then create the gap inventory by auditing afterwards. Anthropic's July 16, 2026 article on code migrations with Claude Code adds that a team may need to do both.